To work at practice level, with no single client's matter selected, a user of the commercial-legal plugin (anthropics/claude-for-legal) needs the `Active matter:` line in the practice-level CLAUDE.md to hold the value `none — practice-level context only`. The matter-workspace skill writes that value and checks with the user for confirmation. The subcommand takes no slug and is called `none`:

```
/commercial-legal:matter-workspace none
```